**Audit list after upgrading the Claude SDK in a streaming agent**

An agent that streams from Claude Opus 5.6 or Claude Sonnet 5.6 with strict tools (`strict: true`, which holds tool inputs to their schemas) can receive a turn whose output never matched the schema. The final message from a stream helper may then close with a `tool_use` block that has only part of its input. Older releases of the SDK tool runner (beta) can execute that call, and upgrading addresses this. The items below remain after the upgrade.

1. **Search for `generate_tool_call_response()` and `generateToolResponse()`.** Current releases still run the incomplete call when either is invoked on such a turn.
2. **Search for `pushMessages()` and `setMessagesParams()`.** Adding the failed turn through either one runs the call as well.
3. **Search for `run_tools_eagerly` and `runToolsEagerly`.** Under this setting a complete call can run before the stop arrives, which is before the code knows how the turn ended.
4. **Confirm the gate in hand-written loops.** A tool runs only if `stop_reason` is `tool_use`, and on a stream only once `message_stop` has arrived.
5. **Handle the `error` event on message threads.** If the stream has already delivered part of the tool call, a schema failure ends it with that event. The request was valid, so discard the output and treat the event as `stop_reason: "schema_enforcement_failed"`.
6. **Remove assumptions about call counts.** Even a successful response can hold fewer tool calls than Claude made.
7. **Review `max_tokens`.** Unreturned output can count toward the limit, so set it near double the expected output.